Anthropic's 2026 Agentic Coding Trends Report predicts that threat actors will scale attacks. It treats agents as a dual-use technology, one that benefits offensive as well as defensive uses, and says it will therefore become more important for engineers to build in security from the start. The report concludes that the balance favors prepared organizations: teams that use agentic tools to bake security in from the start will be better positioned to defend against adversaries using the same technology.